**Worked Example: An SSO Ticket**

The ticket-triage skill in Anthropic's customer-support plugin lists this sample invocation:

```
/ticket-triage User can't connect their SSO — getting a 403 error on the callback URL
```

Suppose, for illustration, that a product bug causes the error, many users are hit, the rest of the product still works, and no workaround exists.

**Category.** SSO (single sign-on) trouble looks like an Account matter. The skill tells Claude that root cause drives the category, so a login failure caused by a bug is filed as Bug. Had the customer added a feature request, the bug would still be primary.

**Priority.** P2 (High) covers a major feature broken, a significant workflow blocked, many users affected and no workaround. Its signs are a broken core workflow in a partially usable product, multiple users or a key account impacted, and time-sensitive work blocked. The SLA expectation for P2 is a response within 4 hours, active investigation the same day, and updates every 4 hours.

**Duplicates.** Before routing, Claude searches by symptom (similar 403 errors), by customer (an open ticket on the same issue) and by product area (recent tickets in that feature area), and compares the report with documented known issues.

**First reply.** The Bug template is the starting point:

```
Thank you for reporting this. I can see how [specific impact]
would be disruptive for your work.

I've logged this as a [priority] issue and our team is
investigating. [If workaround exists: "In the meantime, you
can [workaround]."]

I'll update you within [SLA timeframe] with what we find.
```

Here the workaround sentence is dropped, because none exists.